It seemed natural to a concert-ticketing developer to name the directory entry for Claude after the address of the API itself, so he tried `https://api.anthropic.com`. His Azure tenant would not register it.

He is creating the audience app registration for Workload Identity Federation (WIF), which lets Azure workloads trade a Microsoft Entra ID token for a Claude API access token. Entra restricts `https://` identifier URIs to domains that the tenant itself has verified, so in most tenants a URI like `https://api.anthropic.com` can't be registered.

The format to use is `api://<APP_ID>`, built from the registration's own ID, which Entra accepts everywhere:

```bash
az ad app update --id "$APP_ID" \
  --identifier-uris "api://$APP_ID" \
  --set api.requestedAccessTokenVersion=2
```

Here `$APP_ID` holds the `appId` returned by `az ad app create`. The last line makes tokens for this audience v2.0.